Before a museum's exhibit-labeling agent goes live, the curator asks which of its actions will pause for a person. The Java developer left every toolset's `defaultConfig` (`default_config` in Python, `DefaultConfig` in C# and Go) without a policy.

In Claude Managed Agents on Amazon Bedrock (beta), such a toolset receives a default permission policy, and the answer depends on the toolset:

- The agent toolset (built-in tools) and MCP toolsets (tools from an AgentCore Gateway) get `auto`. A call can run unapproved, wait for approval, or be denied.
- Where `auto` isn't available, those same toolsets get `always_ask`, and each call waits.
- The memory toolset gets `always_allow`, so the agent writes and deletes memories with nobody approving.

If the curator must approve a toolset's calls, the developer sets `{"type": "always_ask"}` as that toolset's default policy and on each `configs` entry that names another policy.